A cleanup script at an insurance brokerage tidies the secrets that Claude uses. One of them refuses to be deleted, and adding a fresh one for the same host fails as well.

Both failures trace back to a read-only credential in the Bundle, the object that holds Claude's repositories, plugins and credentials. The Claude Tag API (beta, Claude Enterprise organizations only) can't change such a credential. An update or delete returns status `400` with `credential_read_only`, and the change has to be made in claude.ai.

The second failure is `credential_host_in_use`, status `409`. It means that the request's `allowed_hosts` covers a host that a read-only credential of the Bundle also covers, and `error.details.credential_id` holds that credential's ID. The developer can either leave the host out of the request or open claude.ai and remove the host from the read-only credential.